When a Claude Code plugin survives a successful project- or local-scope uninstall on Windows, a second install record remains under a different spelling of the folder's path. Check your version before fixing it: releases earlier than v2.1.295 rejected the fix with `Plugin "<name>" is not installed in project scope` and need `claude update`. Then, without changing folder or scope, repeat the command you ran, shown here for project scope:

```shell
claude plugin uninstall <name>@<marketplace> --scope project
```

This run removes the leftover record. Verify with `claude plugin list --json` that the plugin's row has disappeared.